# How to try the Claude Code `diff` mod

A mod is a Claude Code plugin whose behaviour lives in a hooks module. It has one `register(on, options)` entry that hooks the engine's events as functions `($, e, next)`. The `diff` mod provides `/diff`, which shows the session's uncommitted changes in a pane beside the transcript, file by file with their hunks. It ships inside Claude Code, and its folder can also be loaded directly.

**Step 1.** Start Claude Code with the plugin's directory:

```sh
claude --plugin-dir /path/to/diff
```

**Step 2.** Inside a git repository that has a modified file, type `/diff`. The command opens the pane and closes it again, and each toggle leaves `Diff panel shown` or `Diff panel hidden` in the transcript.

**What the mod calls along the way.** Besides `command.register`, the mod calls seven UI functions on `$`:

- `ui.open`
- `ui.close`
- `ui.focus`
- `ui.invalidate`
- `ui.log`
- `ui.resolve`
- `ui.status`

For version control it calls `vcs.detect` and `vcs.diff`. It also calls `process.run`, which it uses for git alone and only read-only.

**If telemetry is missing.** The mod calls `telemetry.log` and `telemetry.mark`, and `$.telemetry` is a noun that belongs to the separate telemetry plugin. Where that noun is absent, the rows are dropped and nothing else about the `diff` mod changes.